**use-zapier.md in the build-connector skill**

`use-zapier.md` is a reference file of the build-connector skill, part of Anthropic's small-business plugin in the GitHub repository anthropics/knowledge-work-plugins (path `small-business/skills/build-connector/reference/use-zapier.md`). It describes the build path taken when discovery turned up no native Claude connector. The file walks through using the Zapier MCP server: authenticating, checking whether an app or action exists, connecting the app's account, enabling exactly the actions the scope named, testing against the business owner's actual use case, and estimating the task bill, since Zapier bills per task.